# How to sign in to Claude Enterprise after your company migrates Claude Desktop

Follow these steps when IT has moved Claude Desktop from a cloud provider to Claude Enterprise.

**Before you start.** If IT asked for memory to be on first, open claude.ai in a browser, sign in with your company account, and turn on memory in your settings.

**Sign in**

1. Quit Claude completely, including from the menu bar or system tray, and reopen it.
2. If it opens as before and doesn't ask for a Claude Enterprise sign-in, pick **Log out** in the account menu, then click **Or sign in with Claude.ai** on the welcome screen. Claude restarts.
3. Sign in to your company's organization on the same computer, in the Windows, macOS, or Linux user account you used before. Allow access to Documents if macOS asks, so that scheduled tasks can migrate.

Your sessions, projects, scheduled tasks, and chats (now shown as tasks) appear. The work in the cloud provider setup is left unchanged.

**Finish up**

- Answer a scheduled task's tool request with **Allow for all scheduled runs**.
- Turn on memory if it is still off, because **Notes from Cowork** can be added only while it is on.
- In **Settings > Privacy > Import**, use **Add instructions** for every listed set, **Add to memory** until **Notes from Cowork** is gone, and **Import…** for a skill missing from **Plugins** or **Customize > Skills**. Notes on how Claude should respond may be left out, so put them in your instructions.
- Recreate remote connectors and missing plugin marketplaces, install plugins from **Plugins** or **Customize > Plugins**, and supply any keys or sign-ins that plugins and extensions require.

**Warning:** never click **Remove** on the home page banner or the Import page. It deletes migrated chats, sessions, and projects, along with work added since.